# Removing the pay-it-yourself fallback

Many Linked billing integrations retry a refused request at the operator's expense. Linked billing is the beta Claude Platform OAuth feature that bills Claude API requests to a customer's linked organization. The first attempt names the customer in the `anthropic-user-profile-id` header and carries this body field, which requires the `user-profiles-billing-2026-10-01` beta header:

```json
{ "billing_policy": { "bill_to": "user_profile" } }
```

The retry switches the payer:

```json
{ "billing_policy": { "bill_to": "self" } }
```

That retry has to go if Anthropic has *limited your organization to billing customers*, a restriction placed on some organizations that pass Claude API access on to their customers. Make these changes:

1. **Delete the retry.** A limited organization can't pay for a model request. One that bills no user profile is refused with `linked_billing_required`.
2. **Check profile types.** Only linked profiles with an `access_type` of `passthrough` are billable, and billing an `application` profile draws the same error.
3. **Surface the 402.** Report `linked_organization_spend_limit_reached` to the customer and mention both possible causes, because the response doesn't reveal whether credit is lacking or a spend limit was hit.
4. **Retire unbillable features.** Message Batches and Claude Managed Agents can't bill a customer, so they're unavailable to you. The Messages API (`/v1/messages`) can bill one unless the request uses billable code execution, and OpenAI SDK compatibility (`/v1/chat/completions`) can too.

Anthropic support accepts requests for additional endpoints. Questions about the restriction go to support or, if you have one, your Anthropic account team.